**A step that must always happen**

Aiko leads a small team whose release process requires a particular script to run after each new source file is created. She writes the requirement in her prompts to Claude Code, and one afternoon a file turns up without it. Her first instinct is to reword the prompt.

Rewording won't close the gap. When Claude Code does something that must never happen in a repo, or skips a step that must always happen, a prompt alone can't guarantee the right outcome. The fix is to enforce the rule through configuration that Claude Code applies itself instead of leaving it to the model.

For Aiko's required step, a hook is the configured control over what gets done. For something Claude must never touch, a deny rule or a managed setting does the same job.